**Which compaction slip-ups cost me Claude's earlier thinking? I keep a few turns after each summary.**

On Claude models with preserved thinking, three mistakes in on-demand compaction (the Claude API beta behind the `compact-2026-09-04` header) invalidate thinking. The "swap" below means replacing summarized messages with the returned `compaction` block.

- **The block is missing from a later request.** Thinking since the swap is invalidated, and earlier thinking is too unless you resend the full history.
- **Summarized messages stay after the block.** The thinking inside them and after them is invalidated.
- **The compaction request uses a different system prompt or tools** than the rest of the conversation. Thinking in any turns you keep is invalidated, which is the case closest to your setup.

The first two can pass without an API error, so a successful response doesn't rule them out.